**Linking again with a refresh token: the checklist**

Linking again replaces a Linked billing connection that has a refresh token (Claude Platform OAuth, beta). Billing through the connection is off from the unlink until the new code exchange succeeds.

1. Agree on a time with someone who holds the Admin or Billing role in the customer's organization.
2. Unlink the customer if the profile reads **Linked**.
3. Request approval with the existing user profile and the same scope, `offline_access` included.
4. Overwrite the stored `connection_id` and OAuth tokens with the new values.

The profile then reads **Linked** again.